A product manager has an initiative that will take several sprints and wants to know how a project tracker should represent something that large. The Canopy build plan, which specifies a JIRA-like app in Anthropic's archived `riv2025-long-horizon-coding-agent-demo` repository, defines five issue types: epic, story, task, bug and subtask. The epic is the one that fits.

In the plan, an epic is a large body of work spanning multiple sprints. It contains child issues, which are stories, tasks and bugs, and its progress is calculated from those children. Epics are displayed on the Roadmap timeline and can have due dates for that timeline. They are also color-coded for visual identification.